# Decision guide: subagent, slash command or system prompt flag in Claude Code

Claude Code's July 2025 releases added or extended three ways of shaping Claude's work. This guide matches each need to the feature and the version that delivered it.

**A specialized task deserves its own agent.** Custom subagents, agents created for specialized tasks, arrived in version 1.0.60 (July 24, 2025), with `/agents` as the starting command. From 1.0.62 (July 28, 2025), typing `@<your-custom-agent>` invoked one, with typeahead. Version 1.0.64 (July 30, 2025) let users specify which model an agent should use.

**A command should be available by name.** Custom slash commands are defined by files such as `.claude/commands/frontend/component.md`. Version 1.0.45 (July 10, 2025) restored namespacing based on subdirectories, so that file became `/frontend:component`, not `/component`. The `argument-hint` frontmatter field came in 1.0.54 (July 19, 2025), and 1.0.57 (July 23, 2025) added support for specifying a model in slash commands.

**The system prompt needs changing.** Two flags covered different cases. `--append-system-prompt` became usable in interactive mode in 1.0.51 (July 11, 2025), where it had been limited to `--print`/`-p`. `--system-prompt-file`, added in 1.0.55 (July 23, 2025), overrode the system prompt in print mode.

**Model choice is the deciding factor.** Slash commands gained model selection a week before agents did, on July 23 against July 30. Shortly after both changes, version 1.0.69 (August 5, 2025) upgraded Opus to version 4.1.